An invoicing product ships a helper script that Claude runs on uploaded forms. When a field is missing, the script crashes with no useful message and leaves Claude to work out why. It also contains a limit of 47 that nobody on the team can explain.

The script is bundled in an Agent Skill, a folder of instructions and files that Claude uses in a code execution environment. Scripts in a Skill should solve problems rather than defer to Claude, and their error handling should be explicit and helpful. They need clear documentation and no "voodoo constants," meaning every value is justified.

The developer documents what the script does and either writes down the reason for 47 or replaces it with a value he can defend. A missing field now yields a specific message: "Field 'signature_date' not found. Available fields: customer_name, order_total, signature_date_signed".